**Getting repository files into a Claude Desktop project**

A user who wants files from a GitHub repository inside a project stored on their computer can add them in a third-party (3P) deployment of Claude Desktop, then use Sync now to fetch the latest version. The option depends on the `projectCoordinatorEnabled` setting being off and on what the organization supplies. Since v20.12914.0 introduced it on 2026-12-31, the required piece has been the built-in GitHub connector.